## `input_schema` says nothing about where a path leads

`input_schema` describes the shape of a Claude API tool's input, for example that `path` is a required string. Passing that check does not make the path safe, because schema validation is not path validation. The `path` value is untrusted model output, and a Python application must confine it to a project root before writing.

```python
from pathlib import Path

ROOT = Path.cwd().resolve()

target = (ROOT / path).resolve()
if not target.is_relative_to(ROOT):
    raise RuntimeError("path is outside the project root")
```